**Do we need a designer to mock up the control that connects a customer's Claude account for billing? And does it link straight out to Claude?**

No design work is needed. Linked billing, in the Claude Platform OAuth beta, has a "Link your Claude organization" button whose HTML, colors, and logo are ready to copy. Put it where your customers manage billing or integrations.

The button doesn't lead directly to Claude's approval page. The browser sends the click to your own back end, and your back end starts the approval with `auth.claude.com`. It does this by sending a pushed authorization request, a call that passes the approval's details from your server, and then redirecting the browser to the approval page. Wire the button to a route on your server.